**Set up with Helm, or set up with Docker Compose**

"Set up with Helm" and "Set up with Docker Compose" are the two setup paths for the MCP tunnel stack in Claude Enterprise. The Helm path deploys the stack on Kubernetes, and the Docker Compose path deploys it on a Linux host. Each path includes testing a tool call. Before deploying by either one, verify the release, a step that is the same for both.